**Q: Slack group DM with Claude. Where does its tool access come from?**

It comes from admin configuration. When Claude Tag (Claude working in Slack) is part of a group DM, it uses the connections an admin set for the workspace and the organization, and it reaches those systems through its own service accounts. So the access in that conversation isn't assembled from the personal accounts of the people in it.

There is one addition. For a task you ask for yourself, Claude can also use the connectors on your own claude.ai account, and it does so only after you allow it. Apart from that case, look at the workspace and organization connections to see what Claude can reach from the group DM.